# Making a New Agent Ask for Approval in Claude Managed Agents on Amazon Bedrock

Claude Managed Agents is available in beta on Amazon Bedrock. An agent there uses toolsets, such as the built-in agent toolset and MCP toolsets, and each toolset has a permission policy that decides whether a tool call runs, waits for a person, or is denied. The policy that makes every call wait for approval is written like this:

```json
{"type": "always_ask"}
```

A toolset holds policies at two levels. The toolset-wide value lives in `default_config.permission_policy`, and the toolset's `configs` field holds entries for individual tools, each of which can carry its own policy. When the two disagree, the entry wins. Requiring human approval therefore means putting `always_ask` in both places: on the toolset's default, and on every `configs` entry that names some other policy. For an agent that doesn't exist yet, make both settings in the request that creates it.

An entry doesn't have to state a policy. One that is sent without a policy is saved with whatever policy the toolset has in that same request. If the create request sets the toolset default to `always_ask`, such entries are stored as `always_ask` too, and only the entries that name something else need attention.

Sessions add one more place to check. A session can override the agent's tools, and the override replaces them. The approval settings on the agent don't carry into that session, so the override needs `always_ask` set in the same two places.

The field names vary by SDK language. Java and PHP use `defaultConfig.permissionPolicy`, while C# and Go use `DefaultConfig.PermissionPolicy` and `Configs`.